**Is the PandaDoc connector for Claude read-only? I assumed it could look documents up but not make or send them.**

It is not read-only. The PandaDoc connector's listing in the Claude Marketplace names five tools, the operations Claude can call through the connector, for creating, changing and sending documents:

```
pandadoc_documents_create
pandadoc_documents_create_from_markdown
pandadoc_documents_update
pandadoc_documents_send
pandadoc_documents_status_change
```

Two of them concern creation: `pandadoc_documents_create` and `pandadoc_documents_create_from_markdown`. Changes are covered by `pandadoc_documents_update` and `pandadoc_documents_status_change`, and sending by `pandadoc_documents_send`. This matches the listing's description of PandaDoc as a way to create, send and track documents for signature directly from a Claude conversation.